There is no combination of model and platform that offers the built-in tools of Claude Managed Agents outside of beta. Moving an agent from `claude-sonnet-4-6` to `claude-fable-5-2` leaves the status as it was, and so does choosing among the Claude API, Claude Platform on AWS and Amazon Bedrock (where web fetch and web search are not available). Those built-in tools are known collectively as the agent toolset.